Upgrading a library is a common habit, but for browser automation in a Claude Managed Agents (beta) `cloud` environment it backfires: another Playwright version would search for a browser build the sandbox does not have. The packages already installed, one for Node.js and one for the `python3` interpreter, find Chromium unaided. They do so because the directory `/opt/pw-browsers` is set ahead of time as the value of `PLAYWRIGHT_BROWSERS_PATH`.